**What `CLAUDE_CODE_WORKER_CHECKIN_SCHEDULE` does**

`CLAUDE_CODE_WORKER_CHECKIN_SCHEDULE` tells Claude Code how long to wait before each reminder that prompts Claude to check on background subagents still running. It applies when a second environment variable, `CLAUDE_AUTO_BACKGROUND_TASKS`, is set to `1`.

```bash
export CLAUDE_AUTO_BACKGROUND_TASKS="1"
export CLAUDE_CODE_WORKER_CHECKIN_SCHEDULE="600"
claude
```

Here the wait before each reminder is 600 seconds. Leaving the schedule variable unset means no reminders are sent. It requires Claude Code v2.1.283 or later.